**Q: I assumed the incident.io connector for Claude was read-only, just for looking things up. Is that right?**

No. According to its Claude marketplace listing, the incident.io connector takes actions as well as showing information. The listing says you can declare and triage incidents, ack (acknowledge) pages, check who's on call, and track follow-ups. Declaring an incident and acknowledging a page both change something in your incident.io workspace, while checking who is on call is a lookup. The listed tool names include write operations too, such as `incident_create`, `escalation_respond`, `follow_up_create` and `follow_up_update`.